A deal lawyer is reviewing documents supplied by the other side, and clauses from them will appear in a visual summary that she opens in her browser. She wonders what happens if that text contains angle brackets or markup.

The dashboard template in Anthropic's claude-for-legal repository has a rule for this that applies to "every dashboard, every time." Every value that came from outside the session must be HTML-escaped before it lands in the document. The template lists OSS (open-source) package and license fields from third-party manifests, counterparty contract text, diligence findings, vendor names, matter descriptions, and any string supplied by a user or a VDR (virtual data room).

Escaping means converting `&`, `<`, `>`, `"` and `'` into entities. It applies when writing into table cells, summary lines, chart labels and tooltip text. The threat being blocked is attacker-controlled content running as browser JavaScript.